Format adherence measures whether a Claude app's output follows the structure it is supposed to have. It is one of the side-channel metrics, the measurements besides output quality that an eval runner can record on every case. The metric comes with a condition: it applies when the app's output is structured. An eval of a flow that returns JSON, for instance, can offer it as an option to track.